Because `unzip` restores symlinks and a .docx from an outside party is untrusted, extraction is done with Python's `zipfile.ZipFile(...).extractall('unpacked')` instead. After that, `scripts/merge_runs.py` runs on the folder so text is findable, `unpacked/word/document.xml` is changed in place and never pretty-printed or reformatted, and `zip -XrDy ../out.docx .` rebuilds the file from inside the folder. An old-format `.doc` needs one step before any of this:

```bash
python scripts/office/soffice.py --headless --convert-to docx file.doc
```

This sequence is how Anthropic's docx skill has Claude edit existing Word documents.